# Study notes: how output ends in a Message Batch request

A request inside a batch sent to `POST /v1/messages/batches` controls the end of its output through two Messages API parameters in `params`: the required `max_tokens` and the optional `stop_sequences`.

## Natural completion

Models normally stop when they have completed their turn. The response then reports a `stop_reason` of `"end_turn"`.

## A custom stop string

The `stop_sequences` array lists text sequences that make the model stop generating. If the model encounters one, `stop_reason` becomes `"stop_sequence"`, and the response's `stop_sequence` value shows which string matched.

```json
{
  "model": "MODEL_ID",
  "max_tokens": 400,
  "stop_sequences": ["###", "DONE"],
  "messages": [{"role": "user", "content": "Hello, Claude"}]
}
```

`MODEL_ID` is a placeholder for a model name. If generation here ends on `DONE`, the response has `stop_reason` equal to `"stop_sequence"` and `stop_sequence` equal to `"DONE"`.

## The token ceiling

The `max_tokens` number is the most tokens to generate before stopping. Four points are worth remembering:

1. It is a maximum and not a target, so the model may stop sooner.
2. Different models allow different highest values.
3. It applies per call to the requested model. Requests that use server tools can call the model several times, which means `usage.output_tokens` can exceed `max_tokens`.
4. Its minimum is `0`, and that value has a special use: the request populates the prompt cache without generating any response.

## Self-check

A request with `max_tokens` of 400 that uses a server tool reports more than 400 in `usage.output_tokens`. Point 3 explains why this can happen.